**I think reply mode in Claude Tag is a channel-only thing, so I can't set it once for the whole Slack workspace. Is that so?**

That is so: only a channel takes a reply mode. An update of a workspace that sends a value is refused, and a workspace update that sends null changes nothing.

For a channel, the Anthropic Terraform provider exposes it as `settings.reply_mode` on the `anthropic_beta_claude_tag_slack_channel` resource. It sets how Claude takes part in the channel and has four nested options: `automatic`, `mention_only`, `always_awake` and `thread`. Sending `automatic` gives Claude's default behavior. Unlike the resource's other five settings, `reply_mode` keeps its current value when `settings` leaves it out.